**Q: Our Claude API bill looks lopsided: a handful of jobs eat most of it, and they aren't even erroring. Is something broken?**

Not necessarily. Spend concentrates in the hardest tasks even when nothing fails. In a 20-problem WideSearch run that Anthropic measured, two problems accounted for 43% of the spend, while the cheapest half of the problems accounted for only 10%.

That shape is why multimodel strategies, architectures that bring a second model into the work, exist on Claude Platform. Their purpose is to spend frontier intelligence on the small, hard tail of a workload without paying frontier rates for everything else. Rank your own jobs by cost to see how heavy your tail is.